**Questions and answers: getting the `claude-security` shell command**

*How does the `claude-security` command get onto a machine?*

The Claude Security plugin for Claude Code ships a skill called `install-cli` for this purpose. The plugin lives in the GitHub repository anthropics/claude-plugins-official, and the skill's instructions for Claude are kept in its SKILL.md file.

*Where is the command written, and what is it for?*

The destination is `~/.local/bin`. The skill's own description gives the purpose: "to run a scan by name from your shell."

*What does the skill ask Claude to execute?*

It asks for exactly one Bash command, `python3 "${CLAUDE_PLUGIN_ROOT}/scripts/cli.py" --install`, which runs the Python script `scripts/cli.py` with the `--install` option.

*What is Claude supposed to show afterward?*

The instruction reads: "Show its output as printed. Do nothing else." Claude's part is limited to running the one command and relaying what it printed.

*What happens if Claude Code blocks the command?*

When Claude Code does not allow the call, `install-cli` directs Claude to tell the user two things: that the call was not allowed, and that nothing was installed.

*Does the skill declare any settings?*

Its front matter, the block of fields at the top of SKILL.md, holds one setting besides the skill's `name` and `description`. That line is `disable-model-invocation: true`.